An IT administrator at a nonprofit is setting up cross-tool search for staff. The organization uses a long list of tools, she cannot hook them all up this week, and she wants to know which to do first and whether the rest are worth the effort.

The Claude marketplace listing for the Enterprise Search plugin answers both questions. The plugin searches the tools connected to it as MCP sources, and according to the listing, the more MCP sources are connected, the more complete the results. The listing recommends starting with chat, email and cloud storage, then adding the wiki, project tracker and CRM as needed. Following that order, she connects the first three now and adds the others when staff need them, since Claude runs its searches across every connected source.